**Can I set my own environment variables for Claude Tag sessions? I'd like to drop a token in there just for my threads.**

Claude Tag has no per-person environment to customize. An admin sets environment variables on the environment that the Slack channel's sessions run on, and every session in the channel reads them. That makes environment variables the wrong place for your token: the values are readable in every session on that environment. For secrets, ask an admin to add a connection instead. A connection holds an external service's credentials, and Claude Tag adds them to requests at the network layer, outside the sandbox. Keep environment variables for non-secret values the channel's sessions share.